**Q: What happens to helpers that are still working when the lead answers? I assumed the run waits for all of them to finish.**

It doesn't wait. In the Claude Cookbook Python notebook "Multi-agent teams under latency pressure and budgets" (September 18, 2026), `run_team` wraps the lead's run in a `try` with this cleanup:

```python
finally:  # the answer is in; helpers still running are no longer needed
    for t in [progress, *helpers.values()]:
        t.cancel()
    await asyncio.gather(progress, *helpers.values(), return_exceptions=True)
```

Here `progress` is the task that prints progress lines and `helpers` maps helper names to their asyncio tasks. All of them are cancelled and then awaited, since helpers still running have no further use once the answer exists. Because this is a `finally` block, the same cleanup runs if the lead fails.